Latency is a limitation of Claude's computer use tool: having Claude operate a desktop might be too slow compared with regular human-directed computer actions. Good fits are jobs where speed isn't critical, with background information gathering and automated software testing as examples, carried out in trusted environments. Claude's actions and logs always need careful review and verification. Tasks that require perfect precision or involve sensitive user information must not be given to it without human oversight.